**Compare config across levels** is where a Claude for Government tenant administrator or organization owner looks up a user whose Chat in Claude Desktop fails on Word, Excel, or PowerPoint attachments or very large PDFs. Update the app first. Then confirm that **Claude Desktop home** isn't **Chat only** and that **Advanced file analysis in Chat** and **Shell commands** are on. For Windows devices, also check that the user runs Claude Desktop installed from the `.msix` package, and that the device has the latest Windows update and meets the Cowork virtualization requirements.